**`bigquery-skill/` as an example of filesystem-based loading**

`bigquery-skill/` is a sample Agent Skill directory:

```
bigquery-skill/
  SKILL.md          (overview, points to reference files)
  reference/
    finance.md      (revenue metrics)
    sales.md        (pipeline data)
    product.md      (usage analytics)
```

For a question about revenue, Claude reads `SKILL.md`, finds the pointer to `reference/finance.md`, and calls bash to read just that file. `sales.md` and `product.md` stay on the filesystem and consume zero context tokens until needed. This filesystem-based model makes progressive disclosure possible, meaning that Claude loads exactly what each task requires.